# How to write the frontmatter for a custom output style in Claude Code

An output style is a set of instructions that fixes Claude's role, tone, and response format for a whole Claude Code session. A custom one is a Markdown file, saved for example in a project's `.claude/output-styles` directory.

**1. Open the file with YAML frontmatter.** The metadata sits at the very top, between two `---` lines. Four fields exist: `name`, `description`, `keep-coding-instructions`, and `force-for-plugin` (for plugin styles only). None of them is required, and each field name is lowercase with hyphens between the words.

**2. Label the style.** `name` and `description` are what you see in the `/config` picker. If you omit `name`, the file name serves as the style's name.

**3. Decide whether Claude will still be coding.** Claude Code's full system prompt contains a section of built-in software engineering instructions. A custom style drops that section unless you set `keep-coding-instructions: true`, because the default is `false`.

```markdown
---
name: Tradeoffs first
description: State the tradeoffs before proposing a change
keep-coding-instructions: true
---

Before proposing a change, list the alternatives you considered and what each one costs.
```

**4. Check which system prompt your model gets.** Depending on the model, Claude Code sends either the full prompt or a shorter one. The shorter prompt never contains the engineering section, so `keep-coding-instructions` does nothing there. If you depend on the field, set `CLAUDE_CODE_SIMPLE_SYSTEM_PROMPT` to `0`, which selects the full prompt whatever the model.

**5. Select the style.** Run `/config` and choose it under **Output style**. In the terminal, Claude Code reads style files at startup, so restart it if you created or edited the file during a running session.